Manual credentials and a Compose file on a developer's machine are the fastest way to try an MCP tunnel, Claude Platform's research preview feature for calling private MCP servers, and that is what the quickstart sets up. Production has two other options. A hardened setup on one host, whether or not programmatic access is turned on, is covered by Deploy with Docker Compose. Kubernetes with automatic credential management is covered by Deploy with Helm.